**Can the app trust this address at sign-in?**

Trust it as verified only when the ID token says so explicitly. With signing in with Claude (beta) and the `email` scope, that happens if the person used a link or code that Anthropic emailed to the address, used organization SSO with an address on one of that organization's verified domains, or used Google with an address Google reports as verified. The claim to test is `email_verified`. It never holds `false`, so a sign-in token without it means unverified.